**I always end up running down the platform looking for my coach, and next month I'm travelling with my father, who needs an accessible coach. Does the RailCore connector for Claude help with either of those?**

Both are covered. RailCore, which brings Indian Railways information into a Claude conversation, can tell you where your coach stops on the platform, and it can also tell you where the accessible coaches are. One of the cards that RailCore displays in Claude shows the coach order, and its tool list includes `get_coach_position` and `accessibility_help`.